**Getting prompts and responses into Anthropic SDK spans**

Prompts and Claude's responses are included in the Anthropic SDK's OpenTelemetry spans when you switch from the default mode, `metadata_only`, to `content`. In Python the change looks like this:

```python
client = Anthropic(open_telemetry={"traces": {"content_mode": "content"}})
```

Setting `ANTHROPIC_OPEN_TELEMETRY_TRACES_CONTENT_MODE=content` in the environment is the alternative. The option being changed is `traces.content_mode`; Go exposes it as `option.WithOpenTelemetryTracesContentMode()`, Rust as `Traces::content_mode()`, C# as `Traces.ContentMode`, and TypeScript, Java and PHP as `traces.contentMode`.